After a long afternoon with Claude Code, a data analyst is irritated but can't say which habit to fix, while her colleague knows his complaint exactly. Both can use `/hookify`, the main command of the hookify plugin in anthropics/claude-plugins-official, and it handles them differently.

The colleague passes arguments, for example `/hookify Warn me when I use rm -rf commands`. The command tells Claude to treat that text as his specific instructions, and still to analyze the last 10-15 user messages for additional context and for examples of the behavior happening.

The analyst types `/hookify` with nothing after it. With empty arguments, the command has Claude launch the conversation-analyzer agent, which scans user prompts for frustration signals and returns structured findings about problematic behaviors.